**Q: My analytical queries turn into unreadable nested blobs. How does Anthropic's data plugin suggest structuring them?**

Its `sql-queries` skill has a pattern titled "CTEs for Readability." A CTE (common table expression) is a named query defined in a `WITH` clause, and the pattern chains three of them, each with a comment. Step 1 defines the base population. Step 2 calculates user-level metrics with a `LEFT JOIN` to events, `COUNT(DISTINCT ...)` and `SUM`. Step 3 aggregates to a summary, which a short final `SELECT` reads and orders.

```sql
WITH
-- Step 1: Define the base population
base_users AS (
    SELECT user_id, created_at, plan_type
    FROM users
    WHERE created_at >= DATE '2024-01-01'
      AND status = 'active'
),

-- Step 2: Calculate user-level metrics
user_metrics AS (
    SELECT
        u.user_id,
        u.plan_type,
        COUNT(DISTINCT e.session_id) as session_count,
        SUM(e.revenue) as total_revenue
    FROM base_users u
    LEFT JOIN events e ON u.user_id = e.user_id
    GROUP BY u.user_id, u.plan_type
),

-- Step 3: Aggregate to summary level
summary AS (
    SELECT
        plan_type,
        COUNT(*) as user_count,
        AVG(session_count) as avg_sessions,
        SUM(total_revenue) as total_revenue
    FROM user_metrics
    GROUP BY plan_type
)

SELECT * FROM summary ORDER BY total_revenue DESC;
```